**What comes back when I create a message batch?**

*I expected Claude's replies from `Batches.Create` in C#, but there's no text on the thing it returned. What am I holding?*

You're holding a batch object rather than the replies. In the Anthropic C# SDK, `client.Messages.Batches.Create` accepts a `BatchCreateParams` and is awaited. Two properties of the returned object drive the rest of the job: `ProcessingStatus` tells you whether to keep polling, and `ID` is what you pass to `Retrieve` for a fresh status and to `ResultsStreaming` for the answers.

```csharp
var batch = await client.Messages.Batches.Create(new BatchCreateParams
{
    Requests =
    [
        new()
        {
            CustomID = "req-1",
            Params = new()
            {
                Model = "claude-opus-5-6",
                MaxTokens = 1024,
                Messages = [new UserMessageParam { Content = "Hello" }],
            },
        },
    ],
});

Console.WriteLine(batch.ID);
```